Each customer of a résumé-tailoring service gets a fresh agent session on Claude Managed Agents. The owner wants no single run to cost more than five dollars, and so far has relied on a line in the prompt asking the agent to be frugal.

A session budget enforces the limit. Available since August 7, 2026, it is a hard cap on a session's spend, priced at public list rates. The amount is given in cents: "500" means $5, while "5" would mean five cents.

The budget can be set in two places. On a single session, it caps that session. On a deployment, it is applied to each session that the deployment starts, which suits a per-customer service. A session that reaches its budget pauses with the `budget_reached` stop reason, and changing or removing the budget resumes it.